**The `thread` field for message threads**

The `thread` request field controls message threads on the Claude API, which keep a conversation on the server. On the first call, send everything as usual with `{"type": "create"}`. On each later call, send only the new messages with `{"type": "continue"}` and the previous response's ID in `previous_message_id`, omitting the system prompt, tools, and earlier turns. The relevant request parts in Python:

```python
first = {"system": system, "messages": history, "thread": {"type": "create"}}

later = {"messages": [new_message], "thread": {"type": "continue", "previous_message_id": previous.id}}
```